An engineering manager is asked by her director which AI model actually answers when her team uses the assistant built into their API tool, and why that one was picked. Her team uses Postman, whose assistant for automating API workflows is named Agent Mode. Anthropic's case study on Postman states that the company selected Claude Opus 4.6 as the default model choice in Agent Mode.

The reason came from Postman's own testing. Postman's evaluation showed Claude Opus 4.6 to be the best-performing model for development and coding tasks, and the selection followed from that result. She can tell her director two things: Opus 4.6 was chosen as the default, and the performance finding is Postman's, drawn from comparing multiple model providers on output quality.